Marta administers IT for a marketing agency, and her change-request form demands a one-line reason for every address she unblocks. Staff will use the Claude for M365 add-in with their Claude accounts, which is the Anthropic API (1P) configuration, so two entries need explaining.

For `claude.ai`, she writes Anthropic OAuth sign-in and feature-flag evaluation. For `api.anthropic.com`, she writes Claude inference, file uploads, code-execution containers, each user's list of MCP connectors, and diagnostic traces. Both are always required in 1P.

The agency's sister company uses a third-party (3P) deployment, with Microsoft Entra ID sign-in and inference on an LLM gateway, Amazon Bedrock, Vertex AI, or Microsoft Foundry. Its form lists `claude.ai/api/`, which is always required there for feature-flag evaluation without sign-in.